**I wrote a pure field-rename script for Security posture activities, and my OCSF `metadata` looks thin. What can't a rename give me?**

Several `metadata` attributes have no counterpart in the Compliance API activity, so your pipeline has to supply them under the OCSF (Open Cybersecurity Schema Framework) 1.6.0 mapping. The version, vendor name and product name are constants. You add `host` to `metadata.profiles`. For `metadata.logged_time`, use the time at which you stored the activity (`stored_at`), in milliseconds since the Unix epoch:

```json
"metadata": {
  "version": "1.6.0",
  "profiles": ["host"],
  "logged_time": 1794495910000,
  "product": { "vendor_name": "Anthropic", "name": "Compliance API" }
}
```

The `logged_time` value here is a sample; the other values shown are fixed.